A university lecturer, Dr. Adeyemi, wants students to get each seminar video quickly. Her teaching assistant wrote a job that tries to grab the Zoom recording the moment the seminar closes, and sometimes it finds nothing there.

The recording pipeline example in the Zoom plugin, from Anthropic's knowledge-work-plugins repository, warns about exactly this assumption. One of its common pitfalls is "Assuming recording is available immediately after meeting ends (processing delays)." A Zoom cloud recording can take time to process after the meeting, so the end of the meeting is not a signal that files are ready. The pipeline in the example instead starts from recording-related webhooks, notifications Zoom sends to an app, such as `recording.completed`, and fetches files through the recordings endpoints when one arrives. The assistant can move the job onto that trigger.